**`export` for Claude Code variables on macOS, Linux and WSL**

The `export` command sets an environment variable that Claude Code reads on macOS, Linux and WSL. Run it first and start `claude` afterwards in the same shell:

```bash
export API_TIMEOUT_MS="1200000"
claude
```

Typed at the prompt, the value lasts only for that terminal session. Adding the same `export` line to `~/.bashrc`, `~/.zshrc` or your shell's profile file sets it for every session.